A university's learning technologist runs a Zoom app built years ago and has been asked to move it from the old broad permissions to the newer, finer ones. In Zoom's terms this is a migration from classic scopes (the legacy type) to granular scopes. The Zoom plugin's zoom-oauth skill lays out the steps in order. First he goes to Manage, selects the app and edits it. On the Scope page he opens the Development tab and clicks **Migrate**. Granular scopes are assigned automatically, so he reviews them, removes any that are unnecessary and marks as optional those that users may decline. Then he tests the app. The last step is to open the Production tab and click **Migrate** there, which comes only after the review and testing.